A Go service labels incoming photos' captions for a vintage-car auction site, behind a gateway that wants the Claude key in `X-Api-Key`. The developer set that header by hand, then found a second key leaving the server: the one exported as `ANTHROPIC_API_KEY` on the host.

In the Anthropic Go SDK for API version `2026-10-21`, a key from that variable goes out as `Authorization: Bearer <key>`. Two options are therefore needed in `anthropic.NewClient`, one to set the header and one to delete the other:

```go
client := anthropic.NewClient(
	option.WithHeader("X-Api-Key", apiKey),
	option.WithHeaderDel("Authorization"),
)
```

`option.WithHeaderDel("Authorization")` is what keeps the environment's key from being sent alongside. The hand-set header has a limit: `environments.WorkPoller` and `environments.EnvironmentWorker` are given their own key, so their requests leave a hand-set `X-Api-Key` out.